Three days is the longest range for an hourly report of token usage per claude.ai Project, and six hours is the longest for a minute-by-minute one. These caps hold on the Claude API's beta endpoint `GET /v1/organizations/analytics/usage` when the only grouping is `claude_project_id` (Claude Enterprise only), Project tags, or the two together, with `time_bucket_width` at "1h" or "1m". A parent organization's API key can't group by a Project tag, and for `claude_project_id` it must use daily buckets or none.

```
GET /v1/organizations/analytics/usage?starting_at=2026-03-01T00:00:00Z&ending_at=2026-03-04T00:00:00Z&time_bucket_width=1h&group_by[]=claude_project_id
```